`foldSessionSummary` (Python `fold_session_summary`), the Claude Agent SDK helper that a `SessionStore` calls inside `append` to build session summaries, is a pure function. The hazard lies in the steps around it. An adapter reads the summary sidecar, folds in a batch, and writes the result, and concurrent `append` calls for the same session can race on that sidecar. The read-fold-write sequence therefore has to be serialized, using a transaction, a compare-and-swap, or a per-session lock.